A nightly Python job at a nonprofit condenses grant agreements with Claude, and the volunteer who maintains it sometimes finds blank entries with no clue about the cause.

A Claude API response can contain no text block at all, for example when the whole `max_tokens` budget went to thinking. The Claude Cookbook guide "Summarization with Claude" handles this case in a helper that fails loudly:

```python
def get_text(response):
    text_blocks = [block.text for block in response.content if block.type == "text"]
    if not text_blocks:
        raise ValueError(
            f"No text block in response (stop_reason={response.stop_reason}); "
            "if stop_reason is 'max_tokens', raise max_tokens."
        )
    return "".join(text_blocks)
```

With this function in the job, a reply without text raises a `ValueError` that reports `response.stop_reason`, the reason the response ended. If that value is `'max_tokens'`, the fix is to raise `max_tokens`.